**Design note: parsing connector permissions from the RBAC Roles API**

This note covers a Python client for the Claude API endpoint `GET /v1/organizations/rbac_roles/{rbac_role_id}/permissions`, available to Claude Enterprise organizations only.

**Dispatch on `resource.type`.** The `resource` of each permission row is a tagged union, so its identifier fields depend on its type. We build a key per kind:

```python
def resource_key(r):
    t = r["type"]
    if t == "organization":
        return (t, r["organization_id"])  # a UUID
    if t == "connector_tool":
        return (t, r["connector_id"], r["tool_name"])
    if t == "connector_scope":
        return (t, r["connector_id"], r["scope"])
    if t == "connector":
        return (t, r["connector_id"])
    return (t,)  # all_connectors has no identifier field
```

**Do not infer the kind of action from a broad resource.** A `connector` or `all_connectors` row may hold a tool-access action (`use`, `always_allow`), the scope action (`grant`), or an authentication-method action (`interactive`, `managed`). The client classifies these rows by the `action` value itself.

**Treat `tool_name` and `scope` as keys, not as display names.** A tool's published name is replaced by a server-encoded `{prefix}_{32-hex}` string, a shortened readable prefix plus a hash, whenever it contains a character outside `[a-zA-Z0-9_-]` or collides with a reserved form. OAuth scopes follow that rule too, and most arrive encoded because `:` and `/` are routine in them. The encoding is stable, which suits comparison, but the published tool name is not recoverable, so the client makes no attempt to decode it.

**Branch on the error code.** The client reads `error.details.error_code` and handles `organization_type_not_supported` (HTTP 400), `parent_organization_required` (HTTP 400) and `rbac_role_not_found` (HTTP 404, no role with that ID). A default branch handles the general HTTP errors.